Explicit membership is the link between a Workload Identity Federation (WIF) service account and any Claude Platform workspace other than the organization's default one. A service account is the non-human identity that federated tokens act as, and those tokens can act in a workspace only when the account belongs to it. The default workspace needs no setup, because every service account is implicitly a member there. Explicit memberships are managed through the Admin API at `/v1/organizations/service_accounts/{service_account_id}/workspaces`.